For a year of menus, a school cafeteria tool has produced allergen-friendly dish descriptions without any reasoning step. Its developer now tests Claude Sonnet 5.6 and keeps the setting that worked on Claude Sonnet 5.5, `"thinking": {"type": "between_tools"}`. The call returns a 400 error beginning `"thinking.type.between_tools" is not supported for this model.` and going on to advise `"thinking.type.adaptive"` with `"output_config.effort"` set to `"low"`.

Claude Sonnet 5.6 always thinks, so thinking cannot be turned off on it, and `"between_tools"` is accepted only by Claude Sonnet 5.5. The closest setup on Claude Sonnet 5.6 follows the message, using adaptive thinking and minimizing it through effort:

```json
{
  "thinking": {"type": "adaptive"},
  "output_config": {"effort": "low"}
}
```

Omitting `thinking` has the same effect as sending `adaptive`. If the tool must have no up-front thinking at all, it needs a model that can turn thinking off.